Does an agent need encouragement between grading rounds? In Claude Managed Agents (beta) it does not: an agent working on an outcome, a goal scored against a rubric, persists by itself until the result is terminal, and "keep going" messages should be left out. A client that wants to change emphasis can steer by sending a `user.message` event. That message is refused with a 400 while the session is paused at `budget_reached`, and likewise at `requires_action` unless async tools are in use, in which case it usually goes through.